A food delivery startup wants a chart of Claude usage per project that zooms from a month to an afternoon. The developer needs to know how far each zoom level can reach.

The Usage and Cost Analytics API sets time resolution with `time_bucket_width`. For reports grouped by project or project tag (beta, header `analytics-usage-cost-2026-08-24`), these limits hold when no other dimension, such as `model`, is in `group_by[]`. `claude_project_id`, project tags, `cost_type` and `token_type` don't count as other dimensions.

| `time_bucket_width` | Longest range | Project tags in `group_by[]` |
| --- | --- | --- |
| `1d` or not set | 31 days | Up to 5 |
| `1h` | 3 days | Up to 1 |
| `1m` | 6 hours | Up to 1 |

The monthly view can group by five tags, but the hourly and minute views must drop to one at most. Setting the width also makes `ending_at` required, and exceeding a limit returns a `400` error.